Some developers spend their working day in a terminal and want an AI coding tool that sits in that same place. Anthropic offers an agentic coding tool that lives in the terminal for exactly this kind of work. That tool is called Claude Code, and it brings Claude into the command-line environment to help build software.